**Q: How do I make one Claude Code plugin mandatory for all our developers and ban another, so nobody can override it locally?**

Use `enabledPlugins` in managed settings. The key can be set in any scope, and managed settings lock it. As a policy, `true` force-enables a plugin, while `false` blocks it at every scope and hides it.

```json
{
  "enabledPlugins": {
    "code-formatter@your-marketplace": true
  }
}
```

Add the banned plugin to the same object with `false`.

A `true` entry isn't sufficient alone: `enabledPlugins` doesn't install a plugin whose marketplace (the catalog it comes from) isn't registered or allowed. Register the marketplace with `extraKnownMarketplaces`, and if you set a `strictKnownMarketplaces` allowlist, include that marketplace's source in it.